**Full masking (Zoom plugin, Form Completion Assistant)**

Full masking is the first and recommended privacy pattern in the Form Completion Assistant use case of the partner-built Zoom plugin in Anthropic's knowledge-work-plugins repository. It hides all sensitive fields completely from the co-browsing support agent by configuring the Zoom Cobrowse SDK as below. The use case assigns it to SSNs, passwords, credit cards and medical records.

```javascript
// All sensitive fields completely hidden
const settings = {
  piiMask: {
    maskType: "custom_input",
    maskCssSelectors: ".pii-mask, .sensitive, [data-private]"
  }
};
```